The live view is the Claude Security plugin's display of a running vulnerability scan. It is on by default and opens with a live map of the code when a scan starts in a Claude Code terminal session. The `/workflows` command in the terminal is a second way to follow each stage. Results are written to a timestamped directory in the folder where you started Claude Code.